A password-protected proxy takes two calls on the Anthropic Java SDK's `AnthropicOkHttpClient.builder()`. The proxy's hostname and port go in through `proxy()`, and authentication is added through `proxyAuthenticator()`. Sending HTTPS requests doesn't call for a different proxy type, since they travel over `Proxy.Type.HTTP` too. The `java.net.Proxy` object handed to `proxy()` looks like this:

```java
new Proxy(Proxy.Type.HTTP, new InetSocketAddress("proxy.example.com", 8080))
```